Round-trip drift and a re-rendered system prompt are the two Tier 1 causes of preserved-thinking breaks on the Claude API. The first is change introduced when messages pass through an SDK or the app's domain model; the second is per-request content, such as a date, a counter or live state, built into the `system` prompt. On a model like Claude Opus 5.5, either one invalidates the `thinking` blocks after the change. Nothing about the product needs these edits, so the fix is to remove them.